Enterprise Frontier Safeguards (EFS) providers, meaning companies that offer EFS to their customers, have two things to avoid in Anthropic's Verification Portal. They shouldn't open the portal from their internal organization, and they shouldn't switch to that organization inside the portal. The restriction lasts until the internal organization is linked to the one that serves customers. Doing either earlier can block that link.